**Review comments on an internal wiki draft about self-hosted workers**

The draft describes prebuilt self-hosted workers for Claude Managed Agents: the `ant` CLI and SDK processes that claim queued work and run session tool calls on a team's own hosts. Four sentences need correction.

> "Workers are generally available on the newest models and beta on older ones."

There is no such split. Prebuilt self-hosted workers are in beta on every model, new or old. Suggested text: "Prebuilt workers are beta regardless of model."

> "The beta header is a version tag we can skip."

Beta headers on the Claude API are what grant access to experimental features and new model capabilities that have not yet joined the standard API. The one for this feature, `managed-agents-2026-04-01`, is required, so the draft should say so.

> "Because tools run on our machines, self-hosting gives zero data retention."

This overstates the rule. Claude Managed Agents is not eligible for zero data retention (ZDR). The only carve-out is for self-hosted Managed Agents under Legacy ZDR, so self-hosting is not sufficient by itself. Suggested text: "Managed Agents is outside ZDR unless it is self-hosted and under Legacy ZDR."

> "Self-hosted workers are exempt from the HIPAA limitation."

They are not. Managed Agents has no HIPAA eligibility, and that holds for each of its sub-features, self-hosted workers included. The draft may have borrowed the Legacy ZDR exception and applied it to HIPAA, but that exception concerns ZDR only.